**Estimating exercise: how much will prompt caching save my Claude agent?**

A developer has two agents without caching: one closes its tasks in about 10 turns, the other in about 30. Which gains more?

**Step 1: count the resends.** By default each turn of an agentic task resends the system prompt, the tool definitions and every earlier turn. Assume equal-sized turns and ignore the fixed prefix. Ten turns send 1 + 2 + … + 10 = 55 turn-sized blocks, and thirty turns send 465. Tripling the length multiplied the input by more than eight, which is the roughly quadratic growth that makes caching the first lever to enable.

**Step 2: find the repeated share.** In the short task, 45 of 55 blocks are repeats. In the long one, 435 of 465 are. Shorter loops re-read less, so they have less to save.

**Step 3: compare with measurements.** Anthropic priced recorded token counts with and without the discount, at each model's default effort:

| Workload | Model | Uncached cost relative to cached |
| --- | --- | --- |
| Short Claude Managed Agents sessions | Claude Haiku 5.5 | 1.7x |
| SWE-bench Pro | Claude Sonnet 5.5 | 3.1x |
| SWE-bench Pro | Claude Opus 5.5 | 3.3x |
| Bug-report triage agent | Claude Sonnet 5.5 | 7.3x |

DeepResearch Bench II runs, reading 89% to 93% of input from cache, went from $40.58 to $5.64 USD per task on Claude Fable 5.1 and from $5.13 to $1.05 USD on Claude Sonnet 5.5.

**Step 4: state the answer with its limits.** The 30-turn agent should gain more. No row predicts the exact multiple, because these are internal, directional results and not guarantees. The developer should measure both agents on real tasks.